**Choosing where a vault secret may be substituted**

A Managed Agents vault credential in the beta Claude API has a secret value that can take the place of a placeholder in an outbound request. Two locations are available for this substitution: a request header value and the request body. The optional boolean `header` covers the first location, and the optional boolean `body` covers the second. Both fields belong to `BetaManagedAgentsInjectionLocationParams`, as in this value:

```json
{"body": true, "header": true}
```